Rosa runs the reporting team at a logistics firm. She has a page of instructions for building the weekly shipment report, two helper scripts, a long glossary and a spreadsheet template, all scattered across her desktop. She wants to hand the whole bundle to an AI agent as one unit.

The Agent Skills format fits this. A skill is a directory, and the one file it must contain is `SKILL.md`, which holds the metadata and instructions. Rosa's other material goes into optional folders: `scripts/` for executable code, `references/` for documentation, and `assets/` for templates and resources.

```
shipment-report/
├── SKILL.md
├── scripts/
├── references/
└── assets/
```

Her helper scripts belong in `scripts/`, the glossary in `references/` and the template in `assets/`. If something suits none of the three, the directory may hold any additional files or directories she likes.